**Can I turn on provisioning in Claude Enterprise now and sort out SSO afterward?**

The order is the reverse. Each Claude Enterprise organization needs single sign-on (SSO) configured before provisioning is turned on. That holds for both paths: just-in-time (JIT) provisioning, which creates a member at first sign-in, and directory sync (SCIM), which pushes members and their group memberships from your directory ahead of time. Both run through your company's identity provider.

The requirement applies per organization. If your company runs two organizations, for example because two business units hold separate Anthropic contracts, each one needs its SSO configuration in place before you enable JIT or SCIM there.